An airline on Claude Enterprise has thousands of employees taking Claude Academy courses. The developer of its training tracker sees `limit=1000` in the Admin API call, fears that the export will stop at a thousand records, and starts writing a loop to request page after page by hand.

The Python SDK already does this. Iterating over the result of the enrollments list call fetches further pages automatically as they are needed:

```python
client = anthropic.Anthropic()

enrollments = client.organization.academy.enrollments.list(
    order_by="updated_at", order="asc", limit=1000
)

for enrollment in enrollments:
    print(enrollment.course_id, enrollment.status.type)
```

Here `limit` is the page size. It doesn't cap the total, so the loop continues past the first 1,000 enrollments (an enrollment is one member's record in one course). The call needs an Enterprise Admin API key with the `read:academy` scope, and organizations with HIPAA readiness enabled can't use it.